A build pipeline for a news-summarizing service gets its Claude API key from another program that prints it. The developer wants to pipe that output straight into a command. The `ant` CLI supports this with `--api-key-stdin`, which reads the API key from standard input. For a bearer token, the matching flag is `--auth-token-stdin`.

Both flags read all of standard input. Nothing is left over for a request body, so the body has to be passed with flags:

```bash
print-key | ant beta:agents create \
  --api-key-stdin \
  --name "Summarizer" \
  --model '{id: claude-opus-5-6}'
```

In this example, `print-key` stands for the developer's own program. The name and model of the agent, a beta resource, travel as flags, while the pipe carries only the credential.